A startup is retiring its meeting-summary prototype. The developer's cleanup script has a line meant to erase everything: destroy the encryption key attached to the Claude Platform workspace.

He should know what acting on a customer-managed key (CMEK) does and doesn't do. This is the key in your own key management service that Anthropic uses to encrypt your data. Revoking or disabling it stops Anthropic from decrypting the protected data within about an hour, but it doesn't delete data. It also can't undo reads that have already happened, and a small set of records stays outside the key altogether.

Deleting the key is the step with no way back, because deletion can't be undone. A disabled key can be re-enabled. If anyone might still want the prototype's data, the script should disable the key and leave it in place.